**Who is Anthropic's Virtual Claude Code Workshop meant for, and how long does it take?**

The Virtual Claude Code Workshop, which Anthropic presents with Tenex, runs for 1.5 hours, or 90 minutes. Anthropic describes it as a product experience for engineers who ship in codebases they did not write. That audience includes platform engineers, product engineers, infrastructure engineers, and the teams that own what runs in production. Its stated focus is the product, the people who build it, and the work engineers do every sprint. If your job involves changing and shipping code that someone else originally wrote, you are the kind of attendee the Claude Code workshop targets.